**Lab exercise: build a `claude-opus-5-6` coding agent in C#, piece by piece**

This exercise uses the beta Claude Managed Agents API through the C# SDK. It assumes a configured `client`.

*Step one: imports.* Agent types are kept in the namespace named after their resource, so code that calls `client.Beta.Agents` starts with `using Anthropic.Models.Beta.Agents;`. Environment and session types follow the same rule, in `Anthropic.Models.Beta.Environments` and `Anthropic.Models.Beta.Sessions`.

*Step two: the toolset.* The agent toolset is the group of tools the agent can call. Give it a default permission policy and per-tool settings:

```csharp
using Anthropic.Models.Beta.Agents;

var toolset = new BetaManagedAgentsAgentToolset20260401Params
{
    DefaultConfig = new() { PermissionPolicy = new BetaManagedAgentsAutoPolicy() },
    Configs =
    [
        new BetaManagedAgentsWebFetchToolConfigParams { Enabled = false },
        new BetaManagedAgentsWebSearchToolConfigParams { Enabled = false },
    ],
};
```

*Step three: the agent.* Supply a name, a model, a system prompt and the tools:

```csharp
var agent = await client.Beta.Agents.Create(new()
{
    Name = "Coding Assistant",
    Model = new BetaManagedAgentsModelConfigParams { ID = "claude-opus-5-6" },
    System = "You are a helpful coding assistant.",
    Tools = [toolset],
});
```

*Check your understanding.*

1. What does `BetaManagedAgentsAutoPolicy` imply for your program? It sets the `auto` policy, under which a call may pause until it is approved. Your event-stream loop is the code that gives that answer.
2. Why are both web tools disabled? This agent writes code and has no need for the web. Web fetch and web search should be enabled only for a job that does need it.
3. Where does the model ID go? It goes in the `ID` property of a `BetaManagedAgentsModelConfigParams`, which is assigned to `Model`.